A Rust project that gives Claude custom tools has to write the request, execute and return cycle by hand, an approach known as the manual agentic loop. The same agent written in Go, Java, C#, PHP, Ruby, TypeScript or Python can hand that cycle to the SDK, because each of those Claude API SDKs includes the automated loop called the tool runner. The feature is in beta in all seven languages.